**Q: I've written two output styles for Claude Code: one is a personal preference, and the other should go to everyone working on our repo. Where does each file belong?**

The folder determines the scope of an output style, which is a markdown file of instructions that changes Claude's role, tone, and output format.

Save your personal style in `~/.claude/output-styles/`. That makes it a user-level style, available in every project you work on.

Put the team style in `.claude/output-styles/` inside the repository. It becomes a project-level style, which you can commit and share with your team. The paths look alike, so watch the leading `~/`: with it, the style is yours across projects, and without it, the style belongs to that repository.